The head of a regional sales team follows the same steps every time she qualifies a lead. She would like an AI agent to follow them too, but suspects this sort of packaging is meant only for programming tasks. Agent skills already cover work like hers, by the account of Andrew Qu, the Vercel Chief of Software who built skills.sh, a registry for discovering and installing skills. Qu told Anthropic he had seen legal skills, marketing skills and sales skills. "Anything that's a process someone wants to embed into an agent, I've seen people make a skill for," he said. He called these some of the best, most novel use cases, especially as coding agents get so good at coding that they need to get better at other things too.